# How to brief the skill-creator Post-hoc Analyzer, and what it reads first

The Post-hoc Analyzer is the skill-creator plugin's agent for explaining why one skill beat another in a blind comparison. It receives seven parameters in its prompt.

**1. Pass the verdict.** Supply `winner`, which is "A" or "B" from the blind comparison, and `comparison_result_path`, the path to the blind comparator's output JSON. The analyzer's first step is to read that file, note the winning side, the reasoning and any scores, and work out what the comparator valued in the winning output.

**2. Pass both skills.** Supply `winner_skill_path` and `loser_skill_path`. The analyzer is told to read each skill's SKILL.md and key referenced files, then identify structural differences in four areas: clarity and specificity of instructions, script and tool usage patterns, example coverage, and edge case handling.

**3. Pass both transcripts.** Supply `winner_transcript_path` and `loser_transcript_path`, which point to the execution transcript of each run. Reading these, the analyzer compares execution patterns. It asks how closely each run followed its skill's instructions, what tools were used differently, where the loser diverged from optimal behavior, and whether either run encountered errors or made recovery attempts.

**4. Pass a destination.** Supply `output_path`, where the analysis results are saved.

The order of reading matches the order above: the comparator's judgment comes first, the skills second and the transcripts third.